**When Rocket Money's Rowan Meets Other Companies' Agents**

Rowan is a financial assistant from Rocket Money, the personal finance app. It is built on Claude, and users reach it by text message to ask about spending, negotiate a bill or cancel a subscription. In a Q&A, Anthropic asked Rocket Money what changes as Rowan starts acting in the world and runs into agents operated by other companies. Aaron Dignan, VP of Product & AI, answered in two parts.

The first part concerned volume. Dignan called these spaces "very tractable" and said that different possibilities open up once Rowan takes action at scale. He offered a hypothetical in which Rowan calls one company's line 30,000 times a day. At some point, he argued, the best move is for the parties to agree to handle those requests at the API layer, meaning programmatically and on behalf of users. The figure of 30,000 illustrates his argument and is not a reported call count.

The second part concerned strategy. Dignan predicted that "a genuinely interesting game theory" is coming. His example was a phone call in which an insurance company's bot answers and Rocket Money's agent is the caller, and he left open the question of the most elegant way to solve it. He said he looks forward to seeing how Rocket Money applies pressure to the system and how the system reacts for the benefit of consumers.

Acting at scale does not, in Dignan's account, mean taking on every job. He described the scope within money alone as almost endless, so the company's discipline is to stay focused instead of saying yes to everything. Because he believes specialization keeps an agent focused and high quality, he said Rocket Money will put "real walls" around what Rowan is.